**Keeping Microsoft 365 traffic between the device and Microsoft**

Claude Desktop on third-party inference can reach Microsoft 365 without routing Microsoft 365 data or tokens through Anthropic's infrastructure. In this arrangement the connector executes on every user's own device, and its traffic flows only between that device and Microsoft. The content does not stay on the device entirely, since the inference provider receives the conversation and the conversation includes what Claude has read. The option that works this way is the local Microsoft 365 connector, as opposed to the Anthropic-hosted remote connector.